"What is allowed to look at our bucket settings when we press the test button?" The question comes from the infrastructure lead at a ski resort whose lift-and-lodging chatbot runs on Claude and stores data in the resort's own Amazon S3 bucket.

In the CloudFormation template for an Enterprise Frontier Safeguards (EFS) customer-held bucket, "Test setup" and later checks use the verify role, `anthropic-efs-${RoleDigest}-verify`. Among its grants, it may:

- list `inventory/*` and `safeguards-data/inventory/*`;
- read the bucket's location, versioning, lifecycle, encryption, public access block, ownership controls, object lock, request payment, replication, metrics, inventory and policy settings;
- read tags (`s3:GetBucketTagging`) and the Intelligent-Tiering configuration (`s3:GetIntelligentTieringConfiguration`);
- call `kms:DescribeKey` on the KMS key that encrypts the bucket.

The lead can check these statements in the copy Anthropic publishes for review. The resort deploys only the file from the Claude Console's **Connect storage** dialog box.